# Retiring a Linked billing app: a shutdown plan

This plan is for a team that is closing an app built on Linked billing, where customers' Claude organizations pay for the app's Claude API usage. The feature is part of Claude Platform OAuth, which is in beta and can change.

**Step 1. Announce the shutdown in your own channels.** Anthropic's emails can't carry this message for you, since their sending and delivery aren't guaranteed. Email is one of three gaps that such an app has to cover itself. The others are customer unlinks, which nobody reports to you, and customer caps, whose amount and consumption you can't see.

**Step 2. Decide whether to end connections individually.** If your back end ends a connection through the API, Anthropic emails that customer's Admin and Billing members. If an Admin of your organization unlinks the customer in the Claude Console, no email is sent. Tell the customer directly whichever way you choose.

**Step 3. Time the test-user cleanup.** Removing a person from the app's **Test users** list ends the connection that this person approved, and the customer gets no email about it. Leave a test user in place while that connection is still needed.

**Step 4. Keep token handling intact while you wind down servers.** A back end that reuses a refresh token more than 30 seconds after its first use ends that connection, again with no email. Restoring an old copy of stored tokens could cut a customer off ahead of schedule.

**Step 5. Delete the app last.** Deletion ends every remaining connection at once, and Anthropic emails nobody.